**`gt` passed on one field and failed after I made it a union. What changed?**

*The raw schema has Pydantic's `gt` keyword, which now sits beside an `anyOf`.*

Its position changed. Claude's structured outputs treat a small group of nonstandard keywords according to where they appear: `example`, plus Pydantic's `ge`, `gt`, `le`, `lt`, `multiple_of`, `max_digits` and `decimal_places`. On an object, or next to `anyOf` or `$ref`, they return a 400 error. Anywhere else the Claude API accepts them but doesn't enforce them. That means your earlier `gt` wasn't constraining the value even when the request succeeded. JSON outputs and strict tool use (`strict: true`) share these limitations, while Claude 5.5 and earlier models have some different rules and limits.